**Using the Python SDK with Claude Managed Agents: after `sessions.list`, where are the sessions, and how do I move forward and back?**

The call returns a page object with sessions in `.data` and the cursors in `next_page` and `prev_page`. Pass either cursor as `page`:

```python
first_page = client.beta.sessions.list(limit=1, agent_id=agent.id)
second_page = client.beta.sessions.list(
    limit=1, agent_id=agent.id, page=first_page.next_page
)
for listed_session in second_page.data:
    print(f"{listed_session.id}: {listed_session.status}")

previous_page = client.beta.sessions.list(
    limit=1, agent_id=agent.id, page=second_page.prev_page
)
```

Here `limit=1` keeps pages tiny so the results span several. `prev_page` is `None` on the first page, and `next_page` is `None` on the last. If you only move forward, you can iterate the page object directly. Claude Managed Agents is in beta.